Schools and school service providers whose regulatory footprint includes FERPA have a notice separate from the website policy: the annual directory-information / rights notice under 34 C.F.R. § 99.37. Three kinds of change need catching against it. One is a new category of disclosure to service providers under the school-official exception, another is a new directory-information element, and the third is any change implicating parental-consent flow-through. Flagging these during a sweep is the job of policy-monitor, a privacy-legal plugin skill in Anthropic's claude-for-legal repository.